**Just the pass/fail totals**

*Compliance API Security posture: I only need counts. Is there a `/summary` path or a `?summary=true` flag?*

Neither exists. The Security posture endpoint, `GET /v1/compliance/organizations/{organization_id}/security_posture`, has no subresources, so you cannot ask it for a summary or for one control. It accepts no query parameters either, and a request that carries any query parameter gets a 400.

What comes back each time is the organization's whole `controls` array, which is never empty. Compute the totals on your side from each control's `rating` (its result). In Python, with `posture` holding the parsed JSON response:

```python
from collections import Counter

totals = Counter(c["rating"] for c in posture["controls"])
```

The same approach covers a single control: fetch the full array and select the entry by its `id`.